A QA tester approves a Zoom sign-in for the app she is checking, steps away for lunch, and then sends the returned code to get a token. Zoom answers with error 4733. The zoom-oauth skill in the Zoom plugin explains it: "Code is expired." An authorization code is the value returned after a user authorizes an app, which the app then exchanges for an access token, and these codes expire in 5 minutes. Her lunch break outlasted the code, so the solution is to restart the flow and exchange the new code within that window. The neighboring error, 4734, reads "Invalid authorization code," and its listed solution is to regenerate the authorization code. In both cases she needs a fresh code.